**When a Claude Code artifact fits**

An artifact, the interactive page Claude Code publishes to claude.ai, is meant for cases where terminal text is the wrong medium for what Claude produced. The test is whether the output is easier to look at and interact with than to read line by line. Claude assembles the page from anything the session can reach, which includes your codebase and data pulled through your connected tools. A page built this way can show things that would take paragraphs to describe.